**To track tokens while streaming from the Claude Messages API, I add up `usage.output_tokens` from every `message_delta` event. They're deltas, so each is an increment, correct?**

That sum can overcount. Despite the event's name, the token counts in a `message_delta` event's `usage` field are cumulative: each figure is the running total so far. A stream can contain one or more `message_delta` events, so adding them counts the same tokens repeatedly whenever there are several. Overwrite your stored number with each new value instead of adding to it.

```sse
event: message_delta
data: {"type": "message_delta", "delta": {"stop_reason": "end_turn", "stop_sequence":null}, "usage": {"output_tokens": 15}}
```

In this event, 15 is the total of output tokens up to that point in the stream.